Rolling a plugin back to an earlier version is a write in the Claude Enterprise Plugins API (`POST /v1/organizations/plugins/{plugin_id}`), and so is removing a group's installation setting (`DELETE /v1/organizations/plugins/{plugin_id}/installation_settings/{target}`). Creating plugins and versions, deleting a plugin, setting installation settings and setting a marketplace's default belong to the same category. One scope on an Enterprise Admin API key grants them all, along with marketplace validation: `write:plugins`. It brings no read access with it, so listing or looking up plugins takes a read scope.